**Per-value approval of bootstrap settings**

Consent for bootstrap-delivered settings in Claude Desktop is recorded per delivered value. A bootstrap server is the organization's HTTPS endpoint that returns a user's configuration, and some values that it sends can need approval in the **Apply settings from your organization?** dialog. If the server later changes a value that the user approved, the dialog appears again. For an entry in `managedMcpServers` or `allowedPluginMarketplaces`, one approval covers the entry's executable-related fields as a unit.